# Checklist: names to search for after installing `anthropic` Python SDK 1.x

Version 1.x of the `anthropic` Python SDK sends HTTP through `httpx2`, a maintained fork of `httpx` with the same API. A project that upgrades by editing imports can work through this list one search at a time.

**1. Deleted transport aliases.** Search for `anthropic.Transport` and for `AsyncTransport` imported from `anthropic._types`. Neither exists in 1.x. Write `httpx2.BaseTransport` for the first and `httpx2.AsyncBaseTransport` for the second.

**2. Deleted proxy aliases.** `anthropic.ProxiesTypes` and `anthropic._types.ProxiesDict` are gone too. Use `httpx2.Proxy`, or pass the proxy URL as a string.

**3. Exception handlers.** `APIStatusError.response` and `APIConnectionError.request` now carry `httpx2` objects. Their attributes match the old ones, so leave attribute reads alone. Change only an `isinstance` test or annotation that names `httpx.Response` or `httpx.Request`.

**4. Raw and streaming responses.** `.http_response`, `.headers` and `.url` are `httpx2` types here as well, with the attributes they always had. Annotations and type checks move to `httpx2.Response`, `httpx2.Headers` and `httpx2.URL`.

**5. Event hooks.** These are the callbacks registered on a custom `http_client`. The SDK's traffic reaches them as `httpx2` `request` and `response` arguments with identical attributes, so update the annotations.

**6. Low-level calls.** `cast_to=httpx.Response` on `client.get`, `client.post` and the sibling methods becomes `cast_to=httpx2.Response`.

| Found in 0.x code | Write for 1.x |
|---|---|
| `anthropic.Transport` | `httpx2.BaseTransport` |
| `anthropic._types.AsyncTransport` | `httpx2.AsyncBaseTransport` |
| `anthropic.ProxiesTypes`, `anthropic._types.ProxiesDict` | `httpx2.Proxy` or a URL string |
| `isinstance(x, httpx.Response)` on an SDK object | `isinstance(x, httpx2.Response)` |
| `cast_to=httpx.Response` | `cast_to=httpx2.Response` |

Items 1 and 2 concern names that were removed. Items 3 to 6 concern objects that changed package but kept their shape. Running `pyright` or `mypy` with 1.x installed is a useful cross-check, since a type checker flags nearly all required edits.